Evaluating a restaurant franchise site involves four unrelated studies: foot traffic, nearby competitors, rent levels and supplier access. A developer's Claude API agent works through them in order within one conversation, and analysts wait for all four durations added up.

Because the studies do not depend on each other, they can run concurrently as subagents. A subagent is a separate request with its own context, and it returns only its finding to the main agent. With four of them in flight at once, the task waits for the slowest study instead of the sum of all four.

The main agent then combines the findings into its recommendation. Speed is not free here: subagents can add cost, since each one reads its own context. The developer should judge the change on the whole task's seconds, quality and cost.